**`/policy-redraft` output filename (claude-for-legal, regulatory-legal plugin)**

`/policy-redraft`, a skill in the regulatory-legal plugin of Anthropic's claude-for-legal GitHub repository, produces a proposed marked-up revision of a policy and saves it under a name that marks it as a draft:

```
[policy-name]-proposed-redraft-[YYYY-MM-DD].md
```

The skill rules out `[policy-name].md` and `[policy-name]-v2.md`. It describes the word "proposed-redraft" and the date as load-bearing, because they prevent the draft from being mistaken for the current version of the policy.